**Q: Once our Claude Code sessions sit behind the self-hosted Agent Proxy, is every way around it closed off?**

Two paths stay open, and you need to plan for each. The self-hosted Agent Proxy (public beta) runs in your network between sessions and the services they call, but it doesn't stop a session from reaching the Anthropic API directly wherever the egress rule allows that. The egress rule is what decides where a runner, and the sessions on it, can connect, so limit it to the proxy. The proxy also doesn't stop a session from reading the secret that a runner starts with. Review both before you move a self-hosted environment's sessions behind it.